**Decision guide: choosing an eval approach in the launch-your-agent skill**

Question Q2b of the launch-your-agent interview asks a founder whether they have real past cases to test a Claude Managed Agents build against. What the skill does next depends on the answer. The rubric mentioned below is the list of per-criterion checks in the run's Outcome.

| The founder has | The skill's approach |
|---|---|
| 2–5 real past cases with known-good results | Treat them as a golden set. One case becomes the v0 kickoff input and the others are held back. Once the rubric passes on case 1, the held-back cases run as additional sessions and are compared with what the founder actually did. |
| One known-good artifact, no inputs | Derive the rubric from the artifact. |
| Real inputs, no right answers | The founder marks each criterion pass/fail by hand on run #1, which sharpens the rubric for run #2. |
| No real data | Synthesize 2–3 plausible test inputs with the founder, and flag the first week of real usage as the eval. |
| A fresh-data recurring task (news, raises, monitoring) | Golden answers age out, so the rubric is the eval. At close, save the day's first verified output as `evals/case-01/expected.md`. |
| Sensitive real data | Use it only if the founder is comfortable, since there is no ZDR (zero data retention). Otherwise hand-redact it or synthesize look-alikes. |

The saved `expected.md` file serves as a regression baseline for the next agent version. It is not a permanent golden answer.

A small set is enough to launch: the skill counts one real case to build against plus 2–4 held back as plenty. Three things are recorded in the build sheet, the files that define the configuration: where the cases live, which session IDs were eval runs, and the verdict for each case.